**Q: How do I pin Zoom RTMS transcripts to English so the language doesn't switch mid-meeting?**

Set it in the transcript block of `media_params` when you send the media handshake. The example in the RTMS lifecycle guide of the partner-built Zoom plugin (anthropics/knowledge-work-plugins repository) uses three values. `content_type: 5` asks for TEXT, `src_language: 9` selects English, and `enable_lid: false` keeps the language fixed with no automatic switching.

```javascript
transcript: {
  content_type: 5,          // TEXT
  src_language: 9,          // English
  enable_lid: false         // Fixed language, no auto-switch
}
```

This block sits beside the `audio` block in the `msg_type: 3` request that the client sends when the media WebSocket opens.